**New to remote sessions here. When I delete an SSH session in Claude Desktop, does its working folder on the server stick around?**

It may not. In Claude Desktop 19.28495.1 or later, if the session works in a folder that the host's `WorktreeCreate` hook made (the hook that runs when you start a session with **Worktree** on), deleting the session also runs the host's `WorktreeRemove` hook. That hook can delete the folder.

One safeguard applies: when the folder is a Git worktree with uncommitted changes, Claude Desktop leaves the `WorktreeRemove` hook unrun. A folder that isn't under Git has no such check, and only the hook itself can protect unsaved work there.